# What Claude Desktop v3.6556.1 brought to Code and Cowork

Claude Desktop v3.6556.1 was released on 2026-10-22 with Claude Code 2.1.308 bundled. Four of its changes are visible in everyday use, two in Code and two in Cowork.

For iOS developers, Code gained more control of the iOS Simulator. Claude became able to press keys such as Return, Delete and the arrows, to rotate the simulator, and to show or hide the on-screen keyboard.

Code also gained a new kind of SSH connection in the macOS and Linux apps, one that takes its host from a command written by the user. It is defined in Claude Code settings as an entry under `sshHostCommands` with three fields: `id`, `name` and `command`. The connection is then made by choosing "Create" with the entry's name in the environment menu. The feature was not offered in third-party deployments.

Cowork's slash menu lost `/schedule`. Typing the command still does something useful: it fills in a request to schedule the task, as the Schedule button does.

The other Cowork change concerned MCP tools that their server marks as needing a person. The in-app card became the only place where such a tool asks for approval. A notification about one of these tools has no Allow button, so the answer has to be given inside the app. A scheduled task goes on without those calls.